**Do students and teachers have to install a separate app to use Rising Academies' Rori or Tari?**

They don't. Both of Rising Academies' Claude-based tools, the student math tutor Rori and the teacher support tool Tari, use WhatsApp to reach people on basic smartphones, and neither requires downloads or banking access. Owen Henkel, Product Manager at Rising Academies, explained the choice in Anthropic's case study: "WhatsApp is the main communication platform in Sub-Saharan Africa." He also pointed to a practical obstacle for standalone apps: "Many phone users can't access app stores without credit cards or formal banking."